# Retrieval-Augmented Generation with Claude: The Six Steps

Retrieval-augmented generation (RAG) answers a question about a document by finding the passage most relevant to the question and sending it to Claude together with the question. Claude Academy's "Building with the Claude API" course divides the full pipeline into six steps:

1. Chunk the source text.
2. Generate embeddings for the chunks.
3. Store the embeddings in a vector database.
4. Embed the user's query.
5. Find the stored embeddings most similar to the query.
6. Build the final prompt and send it to Claude.

The pipeline opens with two transformations. The source document is first broken into chunks, which are pieces of text of manageable size. A company report, for instance, might yield one chunk for its medical research section and another for its software engineering section. An embedding model then converts each chunk into an embedding, a list of numbers that represents the text.

The six steps do not all run at the same time. Chunking, embedding the chunks and storing the results are preprocessing, and they are completed in advance. Once step 3 is finished, the system pauses and waits. Steps 4 through 6 begin only when a user submits a query.

The prompt for Claude is built in the sixth step. The application takes the user's question and the most relevant chunk that the search returned, merges them into a single prompt, and sends that prompt to Claude for a response. The chunk, selected for its semantic similarity to the question, supplies the context for generating an accurate answer. A user who asks what the software engineering department did this year would therefore have the question sent along with the software engineering chunk.